Museum registrar Helen ran the Claude Cookbook recipe "Multi-agent teams under latency pressure and budgets" and found that the agents never consulted her collection records. That is expected: `TASK_TOOLS` and `make_task_handlers(hub)` both start empty, so out of the box the team works from the model's own knowledge (`claude-fable-5-1` by default). She fills them in using the Python template, where `tool` is the recipe's helper for building a definition:

```python
TASK_TOOLS = [
    tool(
        "lookup_record",
        "Look up one record by its key in the records system. Takes a few seconds.",
        {"key": {"type": "string"}},
        ["key"],
    )
]

def make_task_handlers(hub: Hub) -> dict:
    async def lookup_record(agent: str, args: dict) -> str:
        return await records.get(args["key"])  # your own code goes here

    return {"lookup_record": lookup_record}
```

Every agent on the team gets these definitions. The handlers are created fresh for each run, one async function per tool name, and `agent` is the caller's name, such as "lead" or "helper2".